`GetSession` reaches well beyond session metadata on Claude Platform on AWS. This IAM action also authorizes reading the event stream, which is the conversation history, at `GET /v1/sessions/{id}/events` and `GET /v1/sessions/{id}/events/stream`. Session resources are covered too, as are session threads along with each thread's events and stream. `AnthropicReadOnlyAccess`, `AnthropicInferenceAccess` and `AnthropicLimitedAccess` include the action through their `Get*` wildcards, and `AnthropicSelfHostedEnvironmentAccess` grants it explicitly.